**Starting work in one corner of a large repository**

Aiyana's company keeps dozens of services in a single repository and runs Claude Code sessions on its own machines with the self-hosted runner. Her payments team opens every task with "first go to our service's folder", and she would like to drop that line without disturbing the configuration the sessions load.

The self-hosted runner has an option for it. Claude Code 2.1.330 (November 20, 2026) added `--start-dir`, also available as the environment variable `SELF_HOSTED_RUNNER_START_DIR`. It has Claude start its work in a folder of a repository.

Aiyana points either the flag or the variable at the payments folder. Only Claude's starting place changes: settings and hooks load as they would without the option. She should therefore not expect `--start-dir` to switch which settings or hooks apply.